**Question:** Since our Claude Enterprise MCP tunnel's CA is already revoked, I can drop all the cleanup at the end of the replacement, right?

**Answer:** Only one piece of it. For a revoked certificate authority (CA), you follow the usual replacement procedure for what you supplied at deployment (no certificate, a CA and its key, or a server certificate) and skip revoking the old CA.

The setup token cleanup stays. If your procedure uses a setup token, an Owner still revokes it, and on Helm you still delete the `tunnel-setup` Secret. One thing moves to the front: if a connect token leaked, deploy the new connect token before you start the CA replacement.